# Worked Example: Creating a Zoom User and Their Onboarding Meeting

The authorization-patterns reference in the partner-built Zoom plugin (anthropics/knowledge-work-plugins) models a multi-step task in your own backend as a chain: an array of operations, each with a `name`, its `requiredScopes` (OAuth permissions) and an async `execute(token, previousResults)`.

```javascript
const userMeetingChain = [
  {
    name: 'createUser',
    requiredScopes: ['user:write:admin'],
    execute: async (token, previousResults) => {
      return await createUser({
        email: 'new@example.com',
        firstName: 'New',
        lastName: 'User'
      }, token);
    }
  },
  {
    name: 'createMeeting',
    requiredScopes: ['meeting:write:admin'],
    execute: async (token, previousResults) => {
      const user = previousResults.find(r => r.name === 'createUser').data;
      return await createMeeting(user.id, {
        topic: 'Onboarding Meeting'
      }, token);
    }
  }
];

const results = await executeAuthorizedChain(userMeetingChain, accessToken);
```

The second step gets the new user's ID by finding the `createUser` entry among earlier results.

Both scopes are admin scopes. Creating a user and creating a meeting for others are two of seven operations that the reference says cannot be done with user-level OAuth. The other five are listing all users (`user:read:admin`), getting any user's meetings (`meeting:read:admin`), listing any user's recordings (`recording:read:admin`), deleting any recording (`recording:write:admin`) and accessing any user's phone (`phone:read:admin`).

`executeAuthorizedChain` obtains the token's scope string from the `getTokenInfo` helper, splits it on spaces and calls `validateChainPermissions`, which gathers all required scopes into a Set before any step runs. Suppose the token holds `user:write:admin` only. Validation returns `valid: false` with `missingScopes` and the message "Cannot complete operation chain. Missing scopes: meeting:write:admin". The function throws, and no user is created.

With both scopes present, validation returns `{ valid: true }`. The steps then run in order, each receiving the access token and the results so far, and each is recorded as `{ name, success: true, data }`.